A newsroom drafting tool on Claude Managed Agents uses its own rendering store, so the developer wants direct control over how partial text is collected.

Event deltas (beta) support a manual pattern. Note the `id` on `event_start`. On each `event_delta`, append `delta.content.text` to the entry at `(event_id, delta.index)`, creating it on the first delta, and render the running text. When the buffered `agent.message` comes, match by `id`, drop the preview, and render its content. With the Python SDK, where `render` is the app's own function and `stream` was opened with `event_deltas=["agent.message"]`:

```python
previews = {}
for event in stream:
    if event.type == "event_start":
        previews[event.event.id] = {}
    elif event.type == "event_delta":
        blocks = previews.setdefault(event.event_id, {})
        i = event.delta.index
        blocks[i] = blocks.get(i, "") + event.delta.content.text
        render(event.event_id, blocks)
    elif event.type == "agent.message":
        previews.pop(event.id, None)
        render(event.id, event.content)
```

He also closes unreconciled previews on `span.model_request_end`.